Nadia created an OAuth client so that staff at her manufacturing company can sign in to Claude with their Google accounts. The company restricts which apps can access Google data, so she needs to send the Google administrator a precise request.

Her setup is in-app Google sign-in (Claude Desktop 19.28495.1 or later), which connects Claude Desktop on 3P, the desktop app configured for third-party inference, to Claude Models on Google Cloud (Anthropic managed), the Claude API operated by Anthropic and billed through Google Cloud. In an organization with such a restriction, the Google administrator allows the OAuth client under **Security > Access and data control > API controls** in the Google Admin console.

Nadia asks the administrator to choose **Specific Google data** with the scopes, or permissions, that Claude Desktop requests by default:

- `openid`
- `email`
- `profile`
- `https://www.googleapis.com/auth/claude.api`